While adding Claude Opus 5.6 to a houseplant-care assistant on Amazon Bedrock, a developer wonders whether the questions and answers that pass through the model get stored, and whether he has a choice in the matter.

Claude Opus 5.6 is one of Anthropic's Covered Models, and Covered Models require 30-day data retention unless the customer qualifies to use them with zero data retention. By default, then, storage is a condition of using this model. Unless Anthropic or AWS has confirmed that the account can use Claude Opus 5.6 with zero data retention, the model runs only in a Bedrock data retention mode that retains prompts and responses. `aws_review` is one such mode.

The developer can proceed with retention in place. A customer who needs zero data retention asks the account team whether the account qualifies.